**Message threads don't hold fallback model output**

A message thread on the Claude API stores no response that came from the fallback model when the request uses server-side fallback and enables Resumable Messages (beta, header `resumption-2026-10-08`). This matters if the fallback model's response pauses before the turn ends. The client resumes by sending that response's resumption token along with the full conversation, since the thread lacks the response.